**Ending a workflow run: what a client can and can't do**

A workflow run in Claude Managed Agents (beta), the background execution of an agent-written program, isn't ended by any event that a client sends. Archiving the session can end it: an archive that succeeds ends each open run with this result.

```json
{"type": "stopped"}
```

A run's threads are also outside direct control. A client can't stop one by its ID, and can't archive one while its run is open. To stop a run, send a `user.message` asking the agent to stop it.